Getting the Phase 5 file `[Role]-Offer-Letter.docx` into DocuSign takes a click on "Upload Documents", but two steps come before it. An envelope has to be begun through **Start** and then **Send an Envelope** (shown as **New** or **Use a Template** depending on the UI version), and before that the browser has to be at `https://app.docusign.com`. Should DocuSign show a login screen, Claude waits and asks the user to sign in. These instructions open the browser flow of job-post-builder, a skill in Anthropic's Small Business plugin.